**Post-incident question. Some refused Claude API requests never went to a second model, and nothing threw. Our services all read fallback on/off from a shared config. Could that be the culprit?**

It's a known failure mode. A shared flag or a cached setting can drift, and when it does, a request can go out with no fallback and produce no error. Fallback here means sending a request that a safety classifier declined to another model.

The refusal itself stays quiet too: its HTTP status is 200, with `stop_reason` set to `refusal`, so error rates don't include it.

The best practice is to set fallback on the request instead of depending on shared or cached state. To catch a repeat, log every refusal and every response that a fallback model served, then alert on the gap between those counts.